# Troubleshooting a Weak Pattern Consistency Audit in Claude Cowork

In a pattern consistency audit, Claude searches a product for surfaces that already use something like a proposed design pattern and recommends one to reuse. The entries below match common gaps in a draft to their fixes.

**The search seems too narrow.**
One design intent appears under several names. For a filter pattern, list the variants in the prompt: chips, segmented controls, dropdowns, facets. Spelling them out broadens what Claude looks for.

**The audit doesn't show where the product departs from the design system.**
Put your reference component list in the working folder, the folder that Claude reads from in Cowork. Claude uses the list as its starting point and then checks the live product for drift.

**The recommendation has no numbers behind it.**
Check whether Amplitude is connected. This connector is optional for the audit, but it is the one that lets Claude pull engagement and conversion for each surface, so that the reuse recommendation rests on data.

**The recommendation follows precedent but ignores the destination.**
Drop in a screenshot of the place where the pattern is going. Claude can then weigh fit and not only precedent.

**The audit picks a pattern but says nothing about the other surfaces.**
Ask for a consolidation plan by adding this line to the prompt:

```
if I should reuse one, list which other surfaces should migrate to it too
```

With that addition, the audit becomes an item for the design-system roadmap.